A final-answer instruction tells an agent what shape its closing reply should take, and it can move cost sharply. Anthropic measured this on an earlier Claude model with a bug-report triage agent, three runs per instruction, keeping model and tools the same. Asking for one line cost $0.49 USD per run, the original two lines $0.57 USD, and a memo with six headed sections $1.40 USD. Accuracy was 78% to 85% for all three, within run-to-run noise. Prompts should request the answer someone will read, not one that merely looks thorough.